**Q: IT says we're moving off claude.ai next week to Claude Desktop on our company's cloud. I'm new to this. What should I save first?**

Before the move to Claude Desktop on 3P (Claude Desktop on a third-party provider), do the following in claude.ai:

- Download any Word, Excel, PowerPoint, and PDF files Claude created, and export artifacts you need in another format.
- Gather the original files you uploaded to projects and chats, because uploads don't come over.
- Copy your memory and your Instructions for Claude (called Instructions in the newer Settings layout) into a local file.
- Download the skills you built from Customize > Skills.
- Note the connectors you use, so you can ask for any that are missing.